**Q: What does "review by exception" mean at Brex?**

It means that finance teams focus on the exceptions instead of reviewing every expense. Anthropic's customer case study says that Brex's AI approach, built with Claude in Amazon Bedrock, makes this possible and creates a trust-based system that scales. Tim Foster, Engineering Manager at Brex, put the preference this way: "We would rather have people review by exception rather than review as the default." The same study reports that Brex's AI-driven anomaly detection reviews 100% of transactions and identifies out-of-policy spend at the line-item level.